With the Lua LSP plugin, Claude can understand a Lua codebase using full language server capabilities, according to the plugin's Claude marketplace listing. These capabilities include reference finding, symbol renaming, code formatting and syntax validation, with over 20 supported annotations for documentation. The plugin works by integrating the Lua Language Server with Claude Code.